**Q: My plan is to wait until the conversation hits my token limit, summarize once, and carry on. Any downside?**

The downside is latency. The Claude Cookbook recipe "Session memory compaction" calls your plan traditional compaction: one summary is generated once the token threshold is reached. It describes this approach as slow, because the summary is only produced when the context limit is hit, and the user has to wait for it before the conversation continues. The flow runs turn by turn until the context is full, pauses while the summary is generated, and then resumes.

The same recipe teaches an alternative called instant compaction, which uses background threading to build session memory ahead of time and eliminate that wait.